An engineer building a parts-ordering chatbot uses Claude Models on Google Cloud (Anthropic managed). He opens **Connect storage** in the Claude Console to link a bucket, and the dialog asks him to pick a storage provider.

That prompt is a warning sign. The dialog sets up customer-owned storage for Enterprise Frontier Safeguards (EFS, in beta), which keeps a workspace's Sealed Safety Data in a bucket in the customer's own cloud account. On Claude Models on Google Cloud (Anthropic managed), it doesn't ask for a provider, and it fills in the number of the project whose organization will use the bucket.

Any other behavior, such as a provider question or a different project number, means that he is in the wrong organization. He should open the Claude Console from that project and check the filled-in number. Choosing **Google Cloud Storage** as a provider is the step for Claude Platform.